During an outage at his company's model provider, a support engineer named Brandon saved a new skill. The outage is over now, but the skill still isn't usable, and nothing says that it is dangerous.

Skill scanning in Claude Desktop on third-party (3P) gave it the **Not reviewed** result. This means that the security scan didn't produce a result, so the saved version can't be used. It happens, for example, when the provider returns an error or the user is over their token limit.

Once the cause is fixed, Brandon can click **Retry** on the page of the skill, and the same button exists on a plugin's page. In Claude Desktop 20.12914.0 or later, the app also repeats the scan by itself when the user opens the list of skills or plugins, after a wait that grows from 10 minutes to a day.